A book club organizer on a free Claude account pastes a link to a very long essay, asks for a summary, and notices that much of her usage is gone after one request. The cause is web fetch, the feature that retrieves content from a URL when "Web search" is toggled on. When she gives Claude a direct link to a long article or document to analyze or summarize, the entire article is retrieved into Claude's context window, the text Claude works with in the conversation. That can consume a significant portion of a free account's usage limit.

Summarizing a 10,000-word article, for example, uses substantially more of the context window than a regular web search query. Her limits reset every five hours. Before sharing the next link, she can consider whether she needs the full analysis or just key points.